Web fetch under streaming shares one event stream with Claude's text in the Messages API. The web fetch tool retrieves a webpage or PDF, and the stream pauses while that retrieval runs. When it finishes, a new `content_block_start` event delivers a `web_fetch_tool_result` block containing the result, after which Claude's response continues in the same stream. A typical response has a text block at index 0, the `server_tool_use` call at index 1 and the fetch result at index 2.